# Output Templates in Agent Skills

An Agent Skill gives an agent instructions for a class of tasks, with the core instructions kept in a file named `SKILL.md`. Many tasks end in a deliverable that must have a particular shape, such as an analysis report. When the shape matters, the skill should supply a template, which is a skeleton of the finished output with placeholders where the content goes.

Templates beat prose descriptions because agents pattern-match well against concrete structures. A paragraph explaining that a report should open with a summary and close with recommendations is less reliable than showing those headings in order.

Here is a report template as it appears inside `SKILL.md`:

````markdown
## Report structure

Use this template, adapting sections as needed for the specific analysis:

```markdown
# [Analysis Title]

## Executive summary
[One-paragraph overview of key findings]

## Key findings
- Finding 1 with supporting data
- Finding 2 with supporting data

## Recommendations
1. Specific actionable recommendation
2. Specific actionable recommendation
```
````

The introductory line invites the agent to adapt sections to the analysis at hand. The body fixes a title, a one-paragraph executive summary, bulleted findings backed by data, and numbered recommendations that are specific and actionable.

Where a template lives depends on its length and how often it is used. A short one like this can sit inline in `SKILL.md`. A longer template, or one that applies only in certain cases, belongs in the skill's `assets/` directory, with a reference from `SKILL.md`. Stored that way, it loads only when it is needed.